**A refusal handler that expects fields the Claude API didn't send**

Code tested against one request configuration can break on another, because parts of a Claude API refusal's `stop_details` are conditional. A request sent without `fallbacks` gets no suggested model, since `recommended_model` comes only with that setting. Even when the suggestion arrives, it carries no promise that the request is valid for that model. Credit-related data depends on a beta: `fallback_credit_token` and `fallback_has_prefill_claim` show up with one of the fallback credit betas.